Before a call with a long-standing client, an account manager at a software firm wants the whole picture: which problems the client has raised, who the people on their side are, and what the support staff have done so far. His company keeps all of this in Zoho Desk.

The Zoho Desk MCP connector, offered through the Claude marketplace, covers these kinds of records. Its listing says it can retrieve and manage four things: tickets, contacts, accounts, and support activities. Because the connector lets an AI assistant interact with customer support data in natural language, he can ask for the client's account, its tickets, the related contacts and the support activity in plain words.